Before a product demo, a backend developer tries to enter a test room from the team's Windows client and is turned away with 3001. The same build worked last week, and he has twenty minutes to find out why.

In the Zoom Video SDK, 3001 is Session_Join_Failed. The Zoom plugin's Windows troubleshooting guide in Anthropic's knowledge-work-plugins repository gives the cause as an invalid JWT token or session name, and it lays out three checks. First, verify that the JWT token is valid and has not expired. Second, check that the session name matches the token. Third, make sure the token carries the correct role, host or attendee. Working through them in order covers both possible causes: the first and third concern the token itself, and the second concerns how the session name lines up with it.